Mei runs model evaluations through Claude Code in a cloud session and needs to predict how long a background job may live.

In an unattended session like hers, the clock starts when the command enters the background. A command Claude launches there gets 30 minutes, or the `timeout` Claude passes alongside `run_in_background`, capped at 2 hours. A command that began in the foreground and was moved at its timeout gets 30 minutes from the move. If Claude had requested a `timeout` beyond the foreground ceiling (ten minutes by default), the command gets the unused part when that is longer, again up to 2 hours.

One exception matters if Mei scripts the job: in a `-p` run whose prompt is passed as text rather than with `--input-format stream-json`, both defaults drop from 30 minutes to 10. For a 90-minute evaluation, Claude should start it in the background with a matching `timeout`.